Archive searches in a family-history app can take a long time, and the developer wants the research agent to field questions about other relatives in the meantime. The app is new, written in Python, and uses Claude Managed Agents.

Async tools fit: they let the agent keep working and answer messages while tool calls run. They are turned on by one field in the call that creates the session:

```python
session = client.beta.sessions.create(
    agent=AGENT_ID,
    environment_id=ENVIRONMENT_ID,
    async_tools={"type": "enabled"},
)
```

The value is an object with a `type` key, and the method sits under `client.beta.sessions`. The field works only at creation, since no session update turns it on. The developer needs the latest Python SDK, because older versions lack the field, and a model that supports async tools. The client must also answer each call when its event arrives rather than wait for an idle session.